**Q: When should I give up on finding savings in a Claude migration?**

When the whole top row fails. A Claude cost search walks a grid of model tiers by effort levels and enters on the top row, the highest cost-plausible new-generation tier, so those first cells double as a regime test. If that tier misses the pre-registered quality floor at every effort level, your eval sits at or above the models' capability frontier.

In that regime, upgrading is a question of quality and no longer one of cost. Stop searching for a cheaper configuration, and tell the people who asked for the search that this is what the eval showed.